`GET /v1/organizations/plugins/{plugin_id}/versions/{version}` is the Plugins API endpoint that returns a single plugin version, the immutable snapshot of a plugin's files from one upload. It is available to Claude Enterprise organizations and takes an Enterprise Admin API key with the `read:plugins` scope. The `{version}` segment is either a version ID or the literal `latest`, which stands for whichever version the plugin's `latest_version_id` identifies when the request arrives. With the Python SDK:

```python
client = anthropic.Anthropic()

version = client.organization.plugins.versions.retrieve(
    "latest",
    plugin_id="plugin_01Hq3vX8kZcN2mB7pR4tY9wL",
)

print(f"id: {version.id}")
print(f"manifest_version: {version.manifest_version}")
```